**Q: My group update works with PATCH in Zoom SCIM2, so I was going to reuse the same helper and PATCH users to update them too. Any reason not to?**

There is a strong reason not to: PATCH on the user path is the deactivate operation. The Zoom SCIM2 API uses different HTTP methods to update the two resource types, as listed in the SCIM2 reference of the Zoom Plugin for Claude in Anthropic's knowledge-work-plugins repository:

```
PATCH /scim2/Groups/{groupId}   Update a group
PUT   /scim2/Users/{userId}     Update a user
PATCH /scim2/Users/{userId}     Deactivate a user
```

A helper that updates users should send PUT to `/scim2/Users/{userId}`, the operation `userSCIM2Update`. PATCH on that path corresponds to `userADSCIM2Deactivate`.